`BetaManagedAgentsCredential` is the object returned by Archive a Credential, the beta Claude API endpoint at `POST /v1/vaults/{vault_id}/credentials/{credential_id}/archive`. The object represents a credential stored in a vault. Sensitive fields of the credential are never returned in responses, so the object describes the credential without exposing those values to the caller.